Lena runs a procurement agent whose long conversations get summarized automatically. She wants every summary to carry forward supplier names, quoted prices and open questions.

On the Claude API, server-side compaction summarizes older turns through the `compact_20260112` edit, and that edit accepts an `instructions` string that steers what the summary keeps. With the Python SDK, Lena passes these arguments to `client.beta.messages.create`:

```python
betas=["context-management-2025-06-27", "compact-2026-01-12"],
context_management={
    "edits": [
        {
            "type": "compact_20260112",
            "instructions": (
                "Summarize the work so far: the task, decisions made, "
                "supplier names, quoted prices and open questions."
            ),
        }
    ]
},
```

The string replaces the default summarization prompt rather than adding to it. A one-line note such as "also keep prices" would therefore stand in for the default prompt entirely, so Lena writes out everything that the summary should cover.